A museum-ticketing startup and its sister company, which makes a wine-pairing app, share one infrastructure engineer. He has to give each company's Claude workspace its own encryption key, and he wonders how much of each job fits in code.

The ticketing startup's Anthropic Terraform provider block uses Claude Platform on AWS. There he declares the `anthropic_external_key` resource and sets `external_key_id` on an `anthropic_workspace`. The act of attaching checks the key.

The wine app's provider block uses Claude Models on Google Cloud (Anthropic managed). Terraform handles only the first part: he applies `anthropic_external_key`, then moves to the Claude Console to verify the key and attach it.

In both jobs, Anthropic needs access to the key before attachment, and the result is permanent. Neither workspace can later drop its key or swap in another.